**Starting Zoom live transcription on Windows**

To begin captions in a Zoom Video SDK session on Windows, two guards come before the start call: the transcription helper must exist, and `canStartLiveTranscription()` must return true. After both pass, `startLiveTranscription()` is called and its result compared with `ZoomVideoSDKErrors_Success`; `stopLiveTranscription()` later ends transcription. The partner-built Zoom plugin in Anthropic's knowledge-work-plugins repository implements the first guard like this:

```cpp
m_helper = m_sdk->getLiveTranscriptionHelper();
if (!m_helper) {
    std::cout << "Transcription helper not available" << std::endl;
    return false;
}
```

Here `m_helper` is an `IZoomVideoSDKLiveTranscriptionHelper*`.